`BasicClient`, from the `oauth2` crate, is the OAuth client used to fetch access tokens for `credentials()` in an Anthropic Rust SDK (beta) gateway setup. After `cargo add anyhow oauth2`, it is built from a client ID, secret and token URL:

```rust
let token_url = TokenUrl::new("https://auth.example.com/oauth/token".into())?;
let oauth = BasicClient::new(ClientId::new("my-client-id".into()))
    .set_client_secret(ClientSecret::new("my-client-secret".into()))
    .set_token_uri(token_url);
let http = reqwest::Client::builder()
    .redirect(redirect::Policy::none())
    .build()?;
```

Tokens come from `oauth.exchange_client_credentials().request_async(&http)`. Redirects are disabled so the client secret is not sent on to another address.